**How do I know my Claude legal summarization prompt is ready for production?**

*My prompt gives nice-looking lease summaries on the three documents I tried. Can I ship it?*

Three good-looking outputs don't establish readiness. Prompts often need testing and optimization before production, so evaluate your summaries through a systematic process that combines quantitative and qualitative methods. Build an empirical evaluation around the success criteria you defined, then use it to optimize the prompt.

Five metrics are worth considering for legal summaries generated with the Claude API:

- **ROUGE scores:** overlap with an expert-written reference summary.
- **BLEU scores:** precision of n-gram (word sequence) matches against references.
- **Contextual embedding similarity:** closeness in meaning, measured with vector representations.
- **LLM-based grading:** a model such as Claude scores summaries against a rubric.
- **Human evaluation:** legal experts judge the quality themselves.